**How to design an AI agent deployment, following the 2026 State of AI Agents Report**

The 2026 State of AI Agents Report, a guide on claude.com, pairs its survey findings with recommendations. The steps below arrange them for a team planning a deployment.

1. **Look for a high-leverage, complex use case.** The report's examples are customer intelligence that informs sales strategy, contract lifecycle management that connects legal through procurement, and strategic planning agents that synthesize inputs from finance, operations and product teams.

2. **In an enterprise, do the plumbing first.** Technical integration and data infrastructure work should be prioritized upfront, the report says, because AI deployment is a systems challenge and not just a software purchase.

3. **Run change management alongside the technical work.** According to the report's prediction, organizations that handle both dimensions simultaneously will reach value faster than those that focus on technology alone.

4. **Decide where people's time should go.** Asked which tasks employees spent more time on since agents were deployed, 70% of respondents named learning new skills, 66% strategic or creative work, and 60% relationship building with clients or colleagues. A further figure belongs beside these: 56% reported more time on routine or repetitive tasks.

5. **Measure more than throughput.** The report reads its data as suggesting that agents elevate work rather than primarily displace it, with agents handling execution and humans concentrating on judgment, relationships and learning. It recommends tracking task completion rates and also whether people are working on progressively higher-leverage problems.